The presentation tools of the anthropics/commerce-agents merchant agent on Managed Agents are custom tools that the business's portal executes. There are four: `present_metrics`, `present_digest`, `present_change_preview` and `present_suggestions`. The agent uses `present_change_preview` to preview a staged change, meaning a proposal that has been recorded without altering anything live. These four are separate from the merchant tools that the MCP server provides.